Three friends share a Git repository for a fantasy football newsletter written with Claude. Each keeps a personal copy of `config.py` holding the secret and tries to remember not to commit it, which has nearly failed twice.

For Python projects on the Anthropic Python SDK, the suggested arrangement keeps the API key out of source code and out of source control. The key goes into a `.env` file, used together with the python-dotenv package from PyPI:

```
ANTHROPIC_API_KEY="my-anthropic-api-key"
```

The variable name matters. `ANTHROPIC_API_KEY` is the environment variable that the SDK's `Anthropic` client uses by default for its `api_key`, so once the value is in the environment, `client = Anthropic()` needs no argument and the committed code holds no secret.